"Enforce your standards" is one of the data foundation practices in Anthropic's June 3, 2026 article on self-service analytics with Claude. Anthropic's data team found that canonical models and metric definitions only hold when enforced three ways. Tooling structurally routes the analytics agent to them first. CI makes changes that bypass them fail review. A mandate requires downstream teams to build on the governed layer or explain why not. Without enforcement, the team says, governance quickly decays back to the multiple-candidates problem, where several plausible datasets compete for the same concept.